**A small starting definition for a coding helper**

A solo game developer wants an assistant for her build scripts and needs the shortest sensible definition to begin with. She has no custom instructions yet, and the job involves no web browsing.

A minimal Managed Agents agent on Claude Platform takes a name, a model and a tools list. In the Python SDK (beta namespace):

```python
agent = client.beta.agents.create(
    name="Coding Assistant",
    model="claude-opus-5-6",
    tools=[
        {
            "type": "agent_toolset_20260401",
            "default_config": {"enabled": True, "permission_policy": {"type": "auto"}},
            "configs": [
                {"name": "web_fetch", "enabled": False},
                {"name": "web_search", "enabled": False},
            ],
        },
    ],
)
```

The model is `claude-opus-5-6`, and the single tools entry is the agent toolset, `agent_toolset_20260401`. It is enabled by default with the `auto` permission policy, under which a call can pause for approval. Both web tools are switched off. She creates this agent once and keeps `agent.id` for her sessions.